# Decision guide: lazy consensus or a vote in an MCP Working Group

A Lead of a Model Context Protocol (MCP) Working Group, the group type that produces SEPs, implementations and code, has to pick a way to settle each question. SEP-2149 (created 2025-01-15, a Final Process SEP kept as a historical record) names two methods. Lazy consensus works through an announcement and a deadline and allows blocking for substantive concerns. Voting is the other method.

| Nature of the decision | Method under SEP-2149 |
| - | - |
| Routine | Lazy consensus, the default |
| Contested | Vote |
| High-impact | Vote |

**Begin with the default.** A matter that is neither contested nor high-impact goes through lazy consensus. SEP-2149 picked this default so that routine business is decided efficiently and the group spends less effort on meetings. Calling a vote on an ordinary matter runs against that design, since voting is held in reserve.

**Either condition is enough.** The rule reads "contested or high-impact", so a high-impact decision qualifies for a vote without also being disputed.

**Check the authority level separately.** The method says how the group decides, while the group's charter lists which decisions it may make at which level. In the example table from the charter template, technical design within scope needs only Working Group consensus, an additive spec change then needs Core Maintainer approval, and scope expansion requires Core Maintainer approval.

**Do not treat the process as a security control.** SEP-2149 reports no direct security implications. Its contribution is indirect: with clear authority delegation and decision processes, decisions land at appropriate levels with proper accountability.

Interest Groups, MCP's discussion groups, produce recommendations and make no binding decisions.